**Q: I'm new to building on Zoom with Claude. Does Anthropic's plugin repo have anything that helps me run a Zoom App on my own machine?**

Yes. Anthropic's knowledge-work-plugins repository on GitHub contains the Zoom plugin under `partner-built/zoom-plugin`. It is a Claude plugin for planning, building and debugging Zoom integrations. One of its skills, `zoom-apps-sdk`, ships a Debugging Guide at `skills/zoom-apps-sdk/troubleshooting/debugging.md`. That guide covers three areas for Zoom Apps: setting up local development, configuring ngrok (the tool that gives a local server an HTTPS tunnel) and previewing the app's UI in a browser outside Zoom. It also explains which Zoom Marketplace fields to fill in, how to open DevTools in the Zoom client and which environment variables to set.